**`updatedInput` and `updatedToolOutput`**

`updatedInput` and `updatedToolOutput` let Claude Code hooks rewrite content. In `PreToolUse`, `updatedInput` sits directly under `hookSpecificOutput` and replaces a tool's arguments before it runs. In `PermissionRequest`, it goes inside the `decision` object:

```json
{
  "hookSpecificOutput": {
    "hookEventName": "PermissionRequest",
    "decision": {
      "behavior": "allow",
      "updatedInput": { "command": "npm run lint" }
    }
  }
}
```

In `PostToolUse`, `updatedToolOutput` replaces the tool's result, with limits in a Cowork cloud session.